For Claude Platform on AWS, the Messages API beta of progress updates includes Claude Fable 5.2, Claude Fable 5.1, Claude Fable 5, Claude Opus 5.6, Claude Opus 5.5, Claude Sonnet 5.6 and Claude Sonnet 5.5. Progress updates are the short notes on findings and next steps that Claude writes between tool calls. No Claude Mythos model appears on this platform's list. Requests set `thinking.display` to `"updates"` and send the beta `thinking-display-updates-2026-08-18`.